Before linking the accounting system for a cash forecast, a bookkeeper at a catering firm wants to know exactly what will be read from it. The cash-flow-snapshot skill in Anthropic's Small Business plugin pulls four things from the ledger.

First come bank and cash balances from the balance sheet, with their as-of date, which serve as the opening balance; MYOB holds none. Second is the accounts receivable (AR) aging report: customer name, invoice amount, invoice date, due date and days outstanding. Third is accounts payable (AP): vendor name, amount due and due date. Fourth are recurring fixed costs such as rent, payroll and subscriptions, found by looking for recurring transactions. If the firm uses MYOB and no balance can be pulled, the skill has Claude ask what is in the account and as of what date, never assuming a figure.